**Unchecked programs and archives inside a scanned skill**

A compiled program bundled in a saved skill can be run by Claude during a session even though no one has examined it. The same lack of review applies to databases, Office files (Word, Excel, PowerPoint), and archives like `.tar.gz`: the scanning model gets their file names at most. These are the files that the scan can't open under skill scanning in Claude Desktop on third-party (3P). The app accepts skills containing them from version 20.3155.0, and uploaded plugins containing them from version 20.10192.0.